Header row styling in the pitch-deck skill's PowerPoint XML Reference (anthropics/financial-services) uses three settings in the table's OOXML markup. The attribute `b="1"` on `<a:rPr>` makes the text bold. An `<a:solidFill>` with `<a:srgbClr val="FFFFFF"/>` inside `<a:rPr>` colors it white. A second `<a:solidFill>`, inside `<a:tcPr>`, sets the cell background, shown here with the placeholder color `E67E22`.

```xml
<a:tc>
  <a:txBody>
    <a:bodyPr/>
    <a:lstStyle/>
    <a:p>
      <a:pPr algn="l"/>
      <a:r>
        <a:rPr lang="en-US" sz="1000" b="1">
          <a:solidFill>
            <a:srgbClr val="FFFFFF"/>
          </a:solidFill>
        </a:rPr>
        <a:t>Source</a:t>
      </a:r>
    </a:p>
  </a:txBody>
  <a:tcPr>
    <a:solidFill>
      <a:srgbClr val="E67E22"/>
    </a:solidFill>
  </a:tcPr>
</a:tc>
```